**MCP tunnels on the Claude API: who can call through them**

MCP tunnels give a Claude Platform workspace access to private Model Context Protocol (MCP) servers, and two APIs can make use of that access.

| API | Status | Models |
| --- | --- | --- |
| Messages API | Research preview | All models |
| Claude Managed Agents | Research preview | All models |

With the Messages API, the server's tunnel URL goes in the `mcp_servers` array. With Managed Agents, the tunnel is selected in the Claude Console when editing an agent's MCP server list. The upstream servers become reachable once the tunnel has an active CA certificate and a connected tunnel stack.